A bakery wholesaler's lone developer has just regenerated certificates on the machine that connects delivery-route tools to Claude. Two files now sit in a folder, and she wants evidence that they belong together before going further.

Her system is a Docker Compose install of a Claude Enterprise MCP tunnel, which stores its certificate authority (CA) at `data/ca.crt` and its server certificate at `data/tls.crt`. Before switching to a CA that setup added, she runs this on the first host, in the deployment directory, with OpenSSL 3:

```bash
sudo openssl verify -no-CApath -no-CAstore -CAfile data/ca.crt data/tls.crt
```

The output must say `OK`, which confirms that the stored CA signed the stored server certificate. Any other result ends the procedure at that point, and no CA gets revoked. If hers were a research preview tunnel, the step would apply only on release 3.0.0 or later.